Participants still without a breakout room can be listed in a Zoom Windows Meeting SDK app, with the current user marked among them. The Zoom plugin's breakout rooms example does this by appending "(me)" whenever `IBOData::IsBOUserMyself(userId)` is true. It first exits with "No unassigned users" in either of two cases: a null list, or a `GetCount()` of 0. The list of IDs itself comes from `IBOData::GetUnassignedUserList()` on the Data role's interface.

```cpp
IList<const zchar_t*>* unassigned = data->GetUnassignedUserList();
// after the null and GetCount() == 0 checks:
for (int i = 0; i < unassigned->GetCount(); i++) {
    const zchar_t* userId = unassigned->GetItem(i);
    std::wcout << L"  - " << data->GetBOUserName(userId);
    if (data->IsBOUserMyself(userId)) {
        std::wcout << L" (me)";
    }
    std::wcout << std::endl;
}
```